A podcast company has an agent that drafts show notes, and the developer wrote a script that adds up costs and tries to halt expensive runs. She wants the platform to enforce a ceiling for her.

Claude Managed Agents (beta) offers a session budget, a cap on spend measured at public list prices and set when the session is created. When spend reaches the cap, the session pauses, and so does each of its threads. The ceiling is not exact: requests already in progress can complete and their tool calls still run, so the final spend can pass the cap.

For nightly scheduled runs she can use a deployment budget. It applies the same kind of cap to each session the deployment starts. Ten scheduled sessions would each be held to the cap individually, with the same possibility of going past it while work in progress completes.